An error naming a seed directory, after `claude plugin marketplace update <name>` or a `remove` without `--scope`, means the target is a seed marketplace. Claude Code treats the seed, a plugins directory filled at build time, as read-only: nothing is written to it, and `autoUpdate` is forced off for its marketplaces. Removing the marketplace is not how a user leaves a seed plugin that the repository's settings enable. The command for that is `claude plugin disable`.